The coordinator of a neighborhood food pantry built a volunteer signup in Jotform last spring. Now he needs to track it down, check how it looks, fix one field, change a notification, and put it on the pantry's website.

Each of those steps appears in the marketplace listing for Form Creator, a plugin for Claude that works with Jotform. The listing says the plugin can find an existing form, preview it, and edit its fields or notifications. It can also get a share link or embed code, so the coordinator has one option for sending the signup to people and another for placing it on a web page.

To do this, he connects his Jotform account to the plugin, which lets him work with the forms he can access.